A database-migration agent in Python shrinks long jobs like this, with the first message left intact:

```python
summarize(messages[:-k])   # older turns
messages[-k:]              # newest turns, verbatim
```

The Claude API reports `tail_kept`, kind `blocks_removed`: a run of older turns was removed or summarized while the opening message and newest turns stayed verbatim. The preserved-thinking prefix check needs the history before each `thinking` block unchanged, so the thinking in the kept turns cannot verify. The exception is the `compact-2026-09-04` beta, where it verifies behind an on-demand compaction block.

Without that beta, the agent either sends `drop_block` (the `prefix_mismatch_behavior` mode that drops failing blocks) from the compaction onward, or strips that thinking as a recorded decision, never in the middle of a tool round. The developer measures, decides and records the decision. Server-side compaction or context editing is an alternative.